While building a blog publishing tool, a developer starts drafting a long JSON description of fields such as path, old text and new text, so that Claude can edit Markdown posts. That work is unnecessary with the text editor tool on Claude Platform.

Other tools come with an input schema, a description of the arguments Claude may send. The text editor tool is schema-less: the developer supplies no input schema, because the schema is built into Claude's model. For Claude 4 and later models, a type and a name in the Messages API `tools` list are enough, shown here in Python:

```python
tools=[{"type": "text_editor_20250728", "name": "str_replace_based_edit_tool"}]
```

The built-in schema can't be modified. The blog tool's code should therefore read the inputs as Anthropic defines them, such as `command`, `path`, `old_str` and `new_str` for a `str_replace` edit.